A build engineer generates her marketplace file with a script, and a stray newline slipped into the name. On a laptop with an older Claude Code install, validation accused the marketplace of impersonating Anthropic, which sent her hunting for the wrong problem.

The real cause is a hidden character. `claude plugin validate` treats control or bidirectional-formatting characters, such as an escape or a newline, as errors in names. It prints `Marketplace name cannot contain control or bidirectional-formatting characters` for the marketplace, and `Plugin name cannot contain control or bidirectional-formatting characters` for a plugin's `name`. Removing the character fixes either one. The confusing wording on her laptop comes from the version: before Claude Code v2.1.247, a marketplace name with such characters was reported only as `Marketplace name impersonates an official Anthropic/Claude marketplace`.